The `investigation-open` skill is part of the Employment Counsel plugin, `employment-legal`, in Anthropic's GitHub repository anthropics/claude-for-legal. That plugin covers in-house employment law workflows. The skill's job is to open a new internal investigation matter, which involves three things: it runs intake, it generates the sources checklist, and it creates the persistent investigation log for the matter.